**My collected reply only ever holds one event's worth of data**

*Claude API, Go SDK. I create an `anthropic.Message` inside my `for stream.Next()` loop and feed it the event, and nothing adds up. What's the right place for it?*

Declare it once, empty, before the loop starts. A variable created inside the loop body begins fresh on every pass. The body then only has to hand each event to `Accumulate` and check the error that it returns:

```go
message := anthropic.Message{}
for stream.Next() {
    if err := message.Accumulate(stream.Current()); err != nil { log.Fatal(err) }
}
```

Here `stream` is the value returned by `client.Messages.NewStreaming`. Accumulating this way is how Go code gets the finished message, since the Go stream has no `GetFinalMessage()` method. Follow the loop with a `stream.Err()` check before using `message`.